A florist's ordering assistant resends its seasonal catalog and the whole chat on each turn. The developer looks through account settings for a switch that would make repeated text cheaper, then checks the request itself.

That is the right place. On the Claude Messages API, prompt caching (resuming from a stored prompt prefix) applies only when a request opts in with `cache_control`. The field can go in two places. At the top level it enables automatic caching, which puts the breakpoint on the last cacheable block and moves it forward as the conversation grows. On individual content blocks it sets explicit breakpoints, up to 4, for finer control.

A growing chat suits the top-level form, shown in Python:

```python
response = client.messages.create(
    model="claude-opus-5-6",
    max_tokens=1024,
    cache_control={"type": "ephemeral"},
    system="<seasonal catalog>",
    messages=[{"role": "user", "content": "What blooms well in October?"}],
)
```